A `BetaTelemetryDestinationWorkspace` in the Claude API is a beta object standing for one workspace on a telemetry destination's workspace list, and its meaning depends on the kind of list. Under `include`, the entry means the destination covers that workspace. Under `exclude`, the entry means the destination covers every workspace except that one. The Add a Telemetry Destination Workspace endpoint returns an entry of this type.